Nadia edits a company's technical white papers and relies on a homemade script that confirms links load and quotes match. Papers clear the script and still come back from readers for missing numbers or weak sources.

Outcomes in Claude Managed Agents (beta) lets a grader agent judge an artifact against every criterion in a rubric, so clean citations do not earn a pass alone. In the Claude Cookbook's EV-charging example, the grader returned `needs_revision` twice although all six citations were live, matched their quotes and supported their claims. On the first pass, demand charges had no $/kW figure or % of operating cost, and a news article stood where an SEC filing was required. On the second, the citation was an 8-K press-release exhibit instead of a 10-K or 10-Q.

Nadia's rubric can do the same by pairing citation checks with criteria for quantification and source type.